A router that hands summaries from one specialist subagent to another runs its highest risk of losing information when a request spans two domains, according to the answer key of the support-desk example in anthropics/single-agent-loop-kit. In that example's end-to-end eval for the made-up company Tamberwick Home, the tasks that cross two domains, and so put this weak spot to the test, are t11 and t12.